**Lab exercise: port three structured-output calls to `anthropic` Python SDK 1.x**

In this exercise `Order` is a Pydantic model, and structured output means a Claude reply that follows its schema. The three calls below were written for 0.x. Rewrite each for 1.x before reading the solutions.

```python
a = client.beta.messages.parse(..., output_format=Order, stream=False)
b = client.beta.messages.create(..., output_format={"type": "json_schema", "schema": Order.model_json_schema()})
c = client.messages.parse(..., output_format=Order, stream=True)
```

**Solution A.** Remove `stream=False` and change nothing else. Neither `messages.parse` nor `beta.messages.parse` takes `stream` in 1.x, while a class passed as `output_format` is still accepted by `parse()`.

```python
a = client.beta.messages.parse(..., output_format=Order)
```

**Solution B.** `beta.messages.create()` lost its `output_format` parameter, and two rewrites are correct. The dict can move under the `format` key of `output_config`, or the call can switch to `parse()` and pass the class. The second is usually the better choice.

```python
b = client.beta.messages.create(..., output_config={"format": {"type": "json_schema", "schema": Order.model_json_schema()}})
# or
b = client.beta.messages.parse(..., output_format=Order)
```

**Solution C.** The author wanted streaming, which `parse(stream=True)` never delivered. The tool for that is `client.messages.stream()`, which handles the same structured-output types as `parse()`.

```python
with client.messages.stream(..., output_format=Order) as stream:
    message = stream.get_final_message()
if message.stop_reason != "end_turn":
    raise RuntimeError(f"No structured output: {message.stop_reason}")
c = message.parsed_output
```

**Marking notes.** For C, full credit needs three pieces: `get_final_message()` called inside the `with` block, the guard on `stop_reason`, and the object taken from `message.parsed_output`. An answer that reads `parsed_output` without first confirming `"end_turn"` is incomplete.